**Counting attestations that are in effect**

*Terse version: Compliance API Security posture, `attestation != null` means signed off and active?*

No. The response can show an attestation on a control while that attestation is not in effect. The documented example includes one (abridged):

```json
{
  "id": "oauth_conditional_access",
  "status": "not_attested",
  "rating": "not_attested",
  "attestation": {
    "state": "review_due",
    "attested_at": "2026-11-02T09:30:00.008771Z",
    "comment": null,
    "attested_by": {
      "type": "user_actor",
      "user_id": "user_01AbCdEfGhJkLmNpQrStUvWx"
    }
  }
}
```

An object is present, yet `status` and `rating` both read `not_attested`. Its four fields are `state` (whether it is in effect), `attested_at` (when it was made), `comment` (the saved comment) and `attested_by` (the person who attested). Check `state` together with the control's `status`, and note that a `state` of `null` means the attestation is in effect.